Heavy computation inside a Claude Code mod became slower with version 2.1.339, because the mod's own code no longer runs with a just-in-time (JIT) compiler. In the same release, mods gained a way to pick up a conversation from its cached prefix, along with support for messages and tools. The option for continuing is named `from`, and all three additions apply to `$.model.stream` and `$.model.complete`.